Claude asked to read `auth.py`, the app ran the tool, and the contents now have to go back. On the Messages API with progress updates (Claude's notes between tool calls, beta `thinking-display-updates-2026-08-18`) and a model such as `claude-opus-5-5`, the next request repeats the user's question, then the complete first response as the assistant turn, with its `tool_use` block and any thinking blocks. A user turn closes the `messages` array and names the call's ID in `tool_use_id`, as in this Python entry:

```python
{
    "role": "user",
    "content": [
        {
            "type": "tool_result",
            "tool_use_id": "toolu_01D7FLrfh4GYq7yT1ULFeyMV",
            "content": "from session import retry  # tokens last 3600s",
        }
    ],
}
```